**Paying less for a playbook sent with every request**

A security operations chatbot attaches the same 100,000-token response playbook to each analyst question. The developer notices that this repeated text dominates the bill: on Claude Mythos 5, at $10 per million tokens (MTok) of input, it costs $1 every time.

Prompt caching fits here. Repeated content is written to a cache and then read back at a lower rate. Claude Mythos 5, which requires organization verification, has these caching prices:

| Operation | Price |
| :-- | :-- |
| 5-minute cache write | $12.50 / MTok |
| 1-hour cache write | $20 / MTok |
| Cache read | $1 / MTok |

The read price is 10% of this model's base input price, and other models may use a different percentage. For the playbook, a 5-minute write costs $1.25, a 1-hour write costs $2, and each read costs $0.10.